**Q: I count nine events a Claude Code hook can attach to in the plugin-dev hook-development skill. Is that the right number, and what is each for?**

Nine is the number in that skill's quick-reference summary. It lists when each event fires and what to use it for:

| Event | When | Use for |
|---|---|---|
| PreToolUse | Before a tool | Validation, modification |
| PostToolUse | After a tool | Feedback, logging |
| UserPromptSubmit | User input | Context, validation |
| Stop | Agent stopping | Completeness check |
| SubagentStop | Subagent done | Task validation |
| SessionStart | Session begins | Context loading |
| SessionEnd | Session ends | Cleanup, logging |
| PreCompact | Before compaction | Preserve context |
| Notification | User notified | Logging, reactions |

For example, a check that must happen before a tool runs belongs on PreToolUse, while loading project context belongs on SessionStart.